Greta leads a medical-cart design project and wants to brief a junior engineer on what to have ready before asking Claude for a batch of caster-mount versions.

The design-space-explore skill in the Claude for Manufacturing plugin, which generates CAD variants of an existing model, lists five inputs:

- The base model, through a live CAD connection to the open Autodesk Fusion desktop document.
- The parameters to vary, with their ranges, given by the engineer in conversation.
- Constraints, from the engineer in conversation and from the trade study definition.
- Trade study targets and criteria, from the definition used by the `trade-study-report` skill or from a document in M365.
- Prior variants and results, held as documents in M365.

The junior engineer therefore opens the mount in Fusion, comes prepared to state ranges and constraints, and knows where the targets and earlier results are kept.